Connecting a logged API response to the request file behind it, and to the transcript message it corresponds to, is what Claude Code 2.1.274 added to its raw API body logging. The link comes from the event attributes `request_body_id` and `message.id` plus a new index named `index.jsonl`. These additions are part of the output produced by the setting `OTEL_LOG_RAW_API_BODIES=file:<dir>`.